The On-Call Kit's deploy-rollout triage reference (`skills/triage/references/deploy-rollout.md` in anthropics/oncall-kit) sets out five first checks in a fixed order:

1. Build the timeline of what changed.
2. Check whether the deploy pipeline itself is healthy.
3. Look at what the receiver of a call sees.
4. Check whether a manual fix vanished because automation overwrote it.
5. Read one failure in full.

The investigator works down the list and stops as soon as the timeline explains the symptom, so not every incident needs all five.